**Code review: how the Python tool loop reads Claude's responses**

This review covers the core of `chatbot_interaction`, the driver function in the Claude Cookbook customer service agent recipe (published April 3, 2024), which uses the Python `anthropic` library with `MODEL_NAME = "claude-opus-5-5"`. The print statements are removed, and `process_tool_call` is the recipe's function that runs the named tool.

```python
while response.stop_reason == "tool_use":
    tool_use = next(block for block in response.content if block.type == "tool_use")
    tool_result = process_tool_call(tool_use.name, tool_use.input)
    messages = [
        {"role": "user", "content": user_message},
        {"role": "assistant", "content": response.content},
        {
            "role": "user",
            "content": [
                {
                    "type": "tool_result",
                    "tool_use_id": tool_use.id,
                    "content": str(tool_result),
                }
            ],
        },
    ]
    response = client.messages.create(
        model=MODEL_NAME, max_tokens=4096, tools=tools, messages=messages
    )

final_response = next(
    (block.text for block in response.content if hasattr(block, "text")),
    None,
)
```

**Searching by block type is the right choice.** In the recipe's sample output for an order cancellation, the first response stopped with `tool_use`, yet its first block was text. That text held Claude's reasoning inside `<thinking>` tags: `cancel_order` was the relevant tool, it required `order_id`, and the user had supplied "O1". The tool call came second, so code that took the first block would have missed it.

**Every field of the tool call is used.** The `tool_use` block carried a `name` (`cancel_order`), an `input` and an `id` (`toolu_01W3ZkP2QCrjHf5bKM6wvT2s` in the sample). The name and input drive the dispatch, and the ID is echoed as `tool_use_id` in the `tool_result` block.

**The final text is extracted after the loop.** Once the cancellation result had been sent, the sample's next response had the stop reason `end_turn` and a single text block. The `while` condition failed at that point, and the function printed and returned the text. Extracting text from the first response would have produced the reasoning in place of the customer's answer.